**Are chat attachments on desktop and mobile checked too?**

*Does upload checking only work in the browser? Half our staff use the phone app.*

File checks (beta, Inference hooks, Claude Enterprise) also cover Claude Desktop and the mobile apps. Your AI security server can review files that a member attaches in a chat, including one in the unified Claude experience, or in a project. Files attached from a connector are covered when they're stored as files, such as images. Exceptions exist: a plain text or code file that the app reads itself isn't checked, and the new version of projects isn't checked or isn't always checked. Any upload type that Anthropic doesn't list as covered might not be checked.